Wen maintains a Python chatbot for a bike-rental shop. For months her code assumed every Claude API reply held exactly one piece of text, and she displayed that piece to customers. After she gave Claude a function for checking bike availability, some replies started arriving with more than one piece, and her display logic missed the rest.

The response shape changes with tool use in the Claude API. A simple text-only reply comes back as a single text block. When Claude decides to use a tool, the assistant message has several blocks in its `content` list, carrying both text and tool usage information. Wen should go through every entry rather than assume there is one:

```python
for block in response.content:
    print(block)
```

Here `response` is the result of `client.messages.create()` called with a `tools` list.